The list of your connectors, at https://claude.ai/customize/connectors/yours, is where a Claude user confirms that a new connection worked. A connector links Claude to an outside app or service. Once sign-in to the service finishes and the user is back in Claude, a successfully connected connector is in this list and has no **Connect** button.